Will the agent's work be lost if the terminal watching it is released? It will not, because a Claude Managed Agents session keeps running after the viewer leaves, and reconnecting brings back the entire transcript. So a developer can check in, go do something else, and return later. In the terminal view of the `ant` CLI's `ant beta:sessions connect <session-id>`, the keys that leave this way are Ctrl+C and, on an empty input line only, Ctrl+D.